**Labeling tickets with JSON when prefilling isn't available**

A support tool wants each Claude reply as JSON with a category drawn from three allowed values. It used to start the reply itself in a final `assistant` message, a prefill, which models other than Claude 4.5 and earlier reject with a 400 error. The Claude API covers both needs another way. The response can be made to follow a schema, and listing the categories in an `enum` holds the value to those options, apart from capitalization on Claude 5.5 and earlier models. The feature is called structured outputs.